School librarians use a Claude API assistant to prepare background briefs for debate teams from a folder of articles. Coaches like the briefs but cannot tell which article backs which statement, so they search the folder by keyword to check each one.

What the coaches need is an auditable response. Verifying with citations, a basic strategy against hallucination (output that is false or inconsistent with the given context), means having Claude cite quotes and sources for every claim it makes. Each statement then arrives with the evidence a reader needs to trace it.

```text
<documents>
{{DOCUMENTS}}
</documents>

Write a brief on the debate topic. For each claim,
cite a direct quote and name the article it comes from.
```

Citations lower the rate of hallucinations but do not remove them entirely, so a coach should still confirm any quote that an argument depends on.